Amara, a technical program manager, spends each morning sorting overnight issues, and every few weeks discovers documentation describing APIs that have since changed. Both chores follow the calendar.

Each fits a cloud scheduled task in Claude Code (research preview, formerly routines) with a schedule trigger, which runs a saved prompt on a recurring cadence.

For backlog maintenance, the task runs every weeknight in the repository with her issue tracker added as a connector. It reads issues opened since the last run, applies labels, assigns owners based on the area of code referenced, and posts a summary to Slack.

For docs drift, a weekly task scans PRs merged since the last run, flags documentation that references changed APIs, and opens update PRs against the docs repository for an editor to review.